Yuki is debugging the riddle generator of an escape room company and wants two extra steps around one Claude request. Remembering how the client was set up, she starts typing square brackets.

The Anthropic Python SDK uses two different shapes for passing several middleware, the functions that run around each request. The constructor takes a list. `with_middleware()`, which returns a copy of the client with more middleware, takes each function as its own argument. With `logging_middleware`, `first` and `second` as her own functions:

```python
client = Anthropic(middleware=[logging_middleware])

message = client.with_middleware(first, second).messages.create(
    model="claude-opus-5-6",
    max_tokens=1024,
    messages=[{"role": "user", "content": "Write a riddle about a key."}],
)
```

In the copy, the client's middleware comes first and the added ones come last, so `logging_middleware` wraps `first` and `second`. The copy shares the client's HTTP client and should not be closed.